To switch an application to a newer Claude API version such as `2026-10-21`, upgrade the Anthropic client SDK it uses to a new major version. The reason is that the default API version is tied to the SDK's major release, with one API version sent by default per major version. A project using the Python `anthropic` package, for instance, changes API version through a major version upgrade of that package.